**Briefing: Claude's reported role at an Estonian music tech company with no employees**

**Subject.** This briefing covers the Code with Claude session "I built an entire music tech company with Claude", a title that appears in the address of the session's page on claude.com.

**The company.** It works in music technology and is run from Estonia. The session description gives its employee count as zero.

**Where Claude was used.** The description names five areas, which fall into three kinds of work:

- **Programming.** Claude was used across three languages, namely C++, Swift and Elixir.
- **Hardware.** Claude was used in PCB design. PCB stands for printed circuit board, the board on which electronic components are mounted and connected.
- **Business.** Claude was used in go-to-market work, the term for the activities that bring a product to its customers.

The wording on the page is "Claude across C++, Swift, Elixir, PCB design, go-to-market."

**Recognition cited.** The description closes by citing a hackathon prize, in the words "Hackathon Creative Exploration prize." A hackathon is an event at which participants build projects within a limited time, and Creative Exploration is the name given for this prize.

**Attribution.** The Estonian base, the zero headcount, the five areas of Claude use and the Creative Exploration prize are all claims made in the session's description, and anyone repeating them should credit them to that description.